An admin lockout, in a Claude Team plan, Enterprise plan or Claude Console organization that uses single sign-on (SSO), is the situation where none of the Owners or Admins can sign in. Example causes include an expired certificate (SAML connections) or client secret (OpenID Connect connections), a change of or at the Identity Provider (IdP), and a group mapping that removed the administrators. The remedy is to contact Anthropic Support from an Owner's or Primary Owner's email address.